Connectors are how Claude Cowork works directly with a user's systems. The message sweep, a workflow that rounds up unread Slack, Microsoft Teams and Gmail messages by topic, depends on them: before running it, the user adds one connector for each tool that Claude should use. Permissions and access for those connectors stay under the user's control.